Outbound traffic for running sessions can be narrowed to the inference provider alone when Claude Desktop on third-party (3P) is deployed with the offline installer on an air-gapped network. Two things have to be in place first: automatic updates are off, and the model catalog is either disabled or served from an internal mirror. With that configuration, version 19.28495.1 and newer versions of Claude Desktop also leave `downloads.claude.ai` untested in the diagnostic report.